`download_dir` is a parameter of `BetaLocalFilePolicy` in the Anthropic Python SDK's browser toolset (`browser_toolset_20260801`). It does not move downloads, so the driver still has to be pointed at the download directory separately. Its role is to bound the download paths that the model may see, and it plays that role only with `expose_download_paths=True`. The policy below names the directory but leaves that flag unset.

```py
from anthropic.tools.browser import BetaLocalFilePolicy

file_policy = BetaLocalFilePolicy(
    upload_roots=["/task/uploads"],
    download_dir="/task/downloads",
)
```